**Someone told me the Bio Research plugin for Claude can take the files our lab machines export and put them into a single format. Is that accurate, and how many kinds of machine does it handle?**

That is accurate. The Bio Research plugin for Claude converts lab instrument output files to Allotrope Simple Model format, and the conversion supports 40+ instrument types. The input is the file that an instrument outputs, and the result is that data in Allotrope Simple Model format. The plugin's marketplace listing presents this conversion as part of its support for translational work, next to generating FDA/NIH-compliant clinical trial protocols and applying a systematic research problem selection framework.